Members who repeatedly upload big files can end up affecting prompts as well in a Claude Enterprise organization running the beta file checks of Inference hooks. This occurs when **Send file content** is on and the AI security server rejects oversized bodies, since each HTTP `413` counts as a failure and enough of them trip the circuit breaker. Both prompts and files then either fail or pass uninspected, as **Failure handling** dictates. Have the server take the full request size; if it cannot, keep file frames within its limit by reducing **Largest file size (MB)**.